**Q: After design-space-explore generates a CAD variant, what data do I get back about it?**

The `design-space-explore` skill in Anthropic's Claude for Manufacturing plugin makes batches of variants of an existing Autodesk Fusion model by changing its parameters. In Step 5 of its workflow, it captures a set of properties for each generated variant: the parameter values that produced it, its mass, its volume, its bounding box, and any other property the Fusion model computed. The list is open-ended, so mass, volume and bounding box are not the only readings kept. These are values computed by the model itself. The skill does not run analysis, so evaluation results come later, from an analysis tool or a person.